**A ticket that can be closed**

The operations lead for a retail inventory app hears that a second signature is being added on February 5, 2027. She opens a ticket to download the new public key and feed it into her scheduled verification job.

Her job runs `axt-verify`, the tool for verifying the Access Transparency transparency log (beta), Anthropic's signed append-only record of Access Transparency events. The change adds an ML-DSA-65 signature beside the existing ECDSA one on each checkpoint, the log's signed statement of its contents.

No work is needed for this addition. Every `axt-verify` release ships with its keys compiled in, takes no key from the API, and checks the signatures made by the keys it carries. A different case is a new key replacing the ECDSA key: that does require upgrading `axt-verify` on the switch date.